`default_config` is where the permission policy goes on the built-in `agent_toolset_20260401` entry of a Claude Managed Agents agent (beta `managed-agents-2026-04-01`). A `custom` tool entry, one you define yourself, takes `permission_policy` directly with no wrapper. Under the `auto` policy a tool call can pause for your approval. Answer `deny` when nobody is watching the run, and never answer `allow` to every paused call.

On the toolset entry:

```json
"default_config": { "permission_policy": { "type": "auto" } }
```

On a custom tool entry:

```json
"permission_policy": { "type": "auto" }
```